**Wording that gets a skill loaded**

Before Claude loads a custom skill, it reads a short piece of text to judge whether the skill fits the task. Two things make that text effective: a statement of the circumstances in which the skill applies, and the vocabulary someone would naturally use when asking for the task. The text in question is the skill's `description` field, found in the frontmatter of `SKILL.md`, and the practice is to make it specific.